To learn which fields a Claude Managed Agents request has on Amazon Bedrock (beta), look at the SDK's parameter types, because the Bedrock resources come with their own. For agent creation, a Go developer reads `anthropic.BetaBedrockAgentNewParams`, a Java developer reads `com.anthropic.models.beta.bedrock.agents.BedrockAgentCreateParams`, and a C# developer reads `Anthropic.Models.Beta.Bedrock.Agents.BedrockAgentCreateParams`. The type's general name is `BedrockAgentCreateParams`.